# How to Declare the Protocol Version on an MCP Request

This procedure applies to a client that speaks Model Context Protocol (MCP) version `2026-07-28`, the current version of the protocol.

**1. Put the version in `_meta` on every request.** Each request states which protocol version it uses through the key `io.modelcontextprotocol/protocolVersion` inside its `_meta` field:

```json
"_meta": {
  "io.modelcontextprotocol/protocolVersion": "2026-07-28"
}
```

The server accepts or rejects each request independently, so the hundredth request needs the key as much as the first one does.

**2. On Streamable HTTP, send the same value as a header.** When the transport is Streamable HTTP, the version also travels in the `MCP-Protocol-Version` header:

```
MCP-Protocol-Version: 2026-07-28
```

The header does not replace the `_meta` key. Both carry the same value.

**3. Watch for a version error.** A server that does not support the version you declared answers with an `UnsupportedProtocolVersionError`. That error lists the versions the server does support.

**4. Compare that list with the versions your client implements.** If the two have a version in common, retry the request with it. Change the value in `_meta` and, on Streamable HTTP, in the `MCP-Protocol-Version` header as well, so that the two still match.

**5. Report the failure when nothing overlaps.** If no mutually supported version exists, the client has nothing to retry with, and it can surface an error to the user.